**On-call reference: which failed runs stop the schedule?**

In Claude Managed Agents (beta, `managed-agents-2026-04-01`), every trigger of a scheduled deployment tries to create a session. When creation is rejected, the deployment run record for that attempt carries an `error`, and `error.type` gives the reason. Values include `environment_archived_error`, `agent_archived_error`, `vault_not_found_error`, `vault_archived_error`, `session_rate_limited_error` and `unknown_error`. This Python SDK loop prints the failures:

```python
for run in client.beta.deployment_runs.list(deployment_id=deployment.id, has_error=True):
    print(run.created_at, run.error.type, run.error.message)
```

The first question on call is whether the schedule is still live.

| `error.type` | Deployment afterwards | Response |
|---|---|---|
| `session_rate_limited_error` | Tries again at the next occurrence | None required; this trigger is not retried |
| `session_creation_rejected_error` (the run couldn't have async tools) | Not paused | If it repeats, update with `async_tools: {type: "disabled"}` |
| `environment_archived_error`, `vault_archived_error`, `vault_not_found_error` | Paused | Repair or swap the resource, then unpause |

A rate-limited trigger is written down immediately. The row concerns session creation only: rate limits that hit API calls inside a running session are dealt with by that session.

Async tools are a deployment setting, turned on with `async_tools: {type: "enabled"}`, that changes how a client answers a session's tool calls. Since this failure leaves the deployment unpaused, it can recur at later triggers until someone changes the setting.

The last row holds examples of unrecoverable session-creation errors. For these, the deployment's `paused_reason.error.type` mirrors the failed run's `error.type`, so the cause is readable on the deployment itself. Either fix the environment or vault it references, or update the deployment to use a different one. The schedule resumes once you unpause.